The sales director at a manufacturing firm likes the assistant in Excel and asks Dmitri, the messaging administrator, to put it in everyone's mail and calendar as well. Dmitri already has a working file for Excel, Word and PowerPoint.

The Claude Office add-in needs a second manifest for Outlook, because Microsoft's `MailApp` schema differs from the `TaskPaneApp` schema the other three apps share. With Anthropic's `claude-for-msft-365-install` plugin, he runs the same script with the host argument `outlook`, a separate output file, and the same provider keys he used for the office manifest:

```bash
node "${CLAUDE_PLUGIN_ROOT}/scripts/build-manifest.mjs" outlook manifest-outlook.xml \
  <same provider keys as above> \
  graph_client_id=<value>   # only if NOT using Anthropic's app via the consent URL
```

`graph_client_id` is the client ID of the organization's own Entra app for Microsoft Graph. Dmitri adds it only if the firm is not using Anthropic's app through the admin consent URL.